A bigger team, a different skill set and a fresh funding round were once expected at every new phase of a startup's life. That expectation belonged to the traditional growth arc, which assumes the route from idea to scale runs validate → raise → hire → build → raise again → grow → hire more → repeat. The argument that AI has now erased the expectation comes from "The Founder's Playbook: Building an AI-Native Startup," Anthropic's guide to the startup lifecycle in 2026.